**An archived example of an agent that turns issues into apps**

Anyone looking for reference code in which a GitHub issue becomes a full-stack web application, written by an autonomous agent on AWS Bedrock AgentCore with the Claude Agent SDK, can find it in anthropics/riv2025-long-horizon-coding-agent-demo. That project was made for a demo at AWS re:Invent 2025 and has since been archived, so nobody maintains it. The README calls the code a starting point, "not a production-ready template," and advises reviewing the IAM policies, the agent's command allowlist and the test-verification gates before deploying to any account that holds real workloads or data.